**Q: I never set any variable to disable fast mode, but my TypeScript Agent SDK session reports `disabled_by_env`. What does that mean, and what are the other environment and connectivity codes?**

`disabled_by_env` has two causes. One is that `CLAUDE_CODE_DISABLE_FAST_MODE` is set. The other is that the model's region on Google Cloud's Agent Platform doesn't offer fast mode, which involves no variable of yours.

The related values of `fast_mode_disabled_reason` (Claude Code v2.1.219 or later) are:

- `not_first_party`: the session runs on a provider with no fast mode.
- `network_error`: the availability check failed to reach `api.anthropic.com`.
- `pending`: the availability check is still unfinished.
- `unknown`: Claude Code was unable to determine whether fast mode is available.